The beta header for turn-scoped system messages in the Claude API is specific to those messages. Turn-scoped messages share a page with mid-conversation system messages, meaning system messages appended while a conversation is in progress on models that accept them. That page, `https://platform.claude.com/docs/en/build-with-claude/mid-conversation-system-messages.md`, gives the header and also explains the effect on the prompt cache, which matters to applications that cache their prompts.